`inline-tools-2026-09-15` is the header for a Claude API beta that Anthropic announced on September 22, 2026. With this header, a mid-conversation system message (a system message placed partway through a conversation) can carry a tool's full definition in a `tool_addition` block. The feature lets a tool be added or changed mid-conversation without invalidating the prompt cache.